**Coming from Messages API client tools to Managed Agents**

Developers who have written user-defined client tools for the Messages API will recognize the pattern: they describe the operations on offer and what comes back from each, and leave the timing and manner of each call to Claude. Claude Managed Agents, a beta feature that uses the `managed-agents-2026-04-01` header, follows an analogous model for operations beyond its built-in toolset. There the feature goes by the name custom tools.